A member's chat or Cowork tokens can be missing from the `chat` and `cowork` rows of a Claude Enterprise per-user report when that member has turned on Chat and Cowork unified, which brings Cowork's features into claude.ai chat. Both kinds of usage then land under the product value `chat_cowork_unified`. Filtering on it works only where Chat and Cowork unified is available. This applies to the legacy `GET /v1/organizations/analytics/user_usage_report` endpoint, called with a `read:analytics` API key.